**`daily-production-report` is read-only**

The `daily-production-report` skill in Claude for Manufacturing opens its approval gates with the statement "This skill is read-only." It reads data, computes figures, prices losses and proposes moves, and it writes nothing to any system of record. The skill gives that as precisely why Chain 3, the run that produces the report overnight, is safe to run unattended.